To keep easy questions light, the maker of a home-electronics hobby app wrote a keyword filter that guesses which messages deserve careful reasoning. "What does LED stand for?" goes one way, and "my firmware resets whenever the motor starts" goes another. The filter misroutes often.

Adaptive thinking in the Claude Messages API makes that judgment per request. Thinking is Claude's working-out before it answers, and in adaptive mode its amount follows the request: little or none for a one-fact question, and a long pass for a tricky bug. Both messages can go through one configuration, shown here in Python with Claude Opus 5.6:

```python
import anthropic

client = anthropic.Anthropic()

def ask(question):
    return client.messages.create(
        model="claude-opus-5-6",
        max_tokens=16000,
        thinking={"type": "adaptive"},
        messages=[{"role": "user", "content": question}],
    )
```

Because the first block isn't always the answer, the app should read each response by block type.